**Briefing: the Code w/ Claude 2026 San Francisco recordings**

Code w/ Claude 2026 San Francisco was an event whose program was recorded for later viewing. The claude.com website describes the recorded material in two short lines: "Keynotes, demos, and conversations with the teams behind Claude. Recorded at Code w/ Claude 2026 San Francisco and ready to replay."

That description establishes the following details:

- **Event:** The name is Code w/ Claude, written with the abbreviation "w/".
- **Year and city:** The recordings come from the 2026 event in San Francisco.
- **Formats:** The program included keynotes, demos, and conversations.
- **Participants:** The teams behind Claude took part.
- **Availability:** The material was captured at the event and made available to replay.

Because the keynotes, demos, and conversations were recorded, a person who was not in San Francisco for the event could still replay them afterward. The description appears in the Code w/ Claude part of claude.com, on the page at https://claude.com/code-with-claude/session/ldn-ext-community-general-session.